**I'm new to automated review. When Bito's review agent looks at my pull request, what does it check, and where do I see the results?**

Bito's AI Code Review Agent uses Claude's context window to analyze the diffs in a pull request, the relationships between files, and architectural patterns. From that analysis it gives semantic feedback on code quality, identifies anti-patterns and flags potential security flaws. According to Anthropic's case study on Bito, the suggestions are delivered as comments within the pull request and within the engineering team's Git workflows, so you read them where the pull request itself is being reviewed.